**Got a logging wrapper script. Where does it go in the Claude Code hook config?**

Put it at the front of the tool call in the hook's `command` field. Anthropic's December 11, 2025 article on configuring Claude Code hooks shows this with `log-wrapper.sh`, its example bash script that logs each event and then passes the input to your real tool. The example is a PreToolUse hook whose matcher, the filter for which tools trigger it, is "Bash":

```json
{
  "hooks": {
    "PreToolUse": [
      {
        "matcher": "Bash",
        "hooks": [
          {
            "type": "command",
            "command": "log-wrapper.sh your-tool-command.py"
          }
        ]
      }
    ]
  }
}
```

Here `your-tool-command.py` is a placeholder, so substitute the name of your own script.